**Expressing server certificate rules for a Claude Enterprise MCP tunnel as Python checks**

An MCP tunnel in Claude Enterprise sets requirements for the server certificate only when you issue that certificate yourself. You then supply two PEM-encoded files: the certificate as `tls.crt` and its key, with no passphrase, as `tls.key`. The plain Python function below restates several of the rules. Its dictionary keys are made up for this illustration and are not a platform API.

```python
def problems(cert, ca_subject_key_id, hostnames, tunnel_domain):
    found = []
    if cert["authority_key_id"] != ca_subject_key_id:
        found.append("AuthorityKeyIdentifier mismatch")
    if cert["key_type"] == "RSA":
        if cert["bits"] < 2048:
            found.append("RSA key too small")
    elif cert["key_type"] != "ECDSA" or cert["curve"] not in ("P-256", "P-384", "P-521"):
        found.append("unsupported key")
    names = set(cert["dns_names"])
    if f"*.{tunnel_domain}" not in names and not set(hostnames) <= names:
        found.append("route not covered")
    eku = cert["extended_key_usage"]
    if eku is not None and "serverAuth" not in eku:
        found.append("serverAuth missing")
    return found
```

The first check ties the certificate to its certificate authority (CA). The CA must carry a `SubjectKeyIdentifier`, and the server certificate's `AuthorityKeyIdentifier` must be present and match it.

The key check accepts RSA of 2,048 bits or more, or ECDSA on the named curves P-256, P-384, or P-521.

The name check reflects the two choices for Subject Alternative Name: one DNS name for each route's hostname, or the wildcard `*.<your-tunnel-domain>`, which covers every route.

The last check is conditional. A certificate without `ExtendedKeyUsage` passes, while one that has the extension must list `serverAuth`.

The function is not complete. Among the rules it leaves out, the certificate must be within its validity period and its signature must be SHA-256 or stronger.